**Turning an agent's tool steps into XML for Claude**

Tool information travels inside the LangChain XML agent in an object called `agent_scratchpad`, separate from the user's input text. Before the LLM can be given that information, it must be rewritten in the agent's XML format. In the Claude Cookbook tutorial published March 14, 2024 (Python, langchain 0.1.11), every action and its observation are appended to a single string by a function named `convert_intermediate_steps`:

```python
def convert_intermediate_steps(intermediate_steps):
    log = ""
    for action, observation in intermediate_steps:
        log += (
            f"<tool>{action.tool}</tool><tool_input>{action.tool_input}"
            f"</tool_input><observation>{observation}</observation>"
        )
    return log
```